**Where's the reason field on a redacted block? I figured Claude Managed Agents would tuck an explanation or the original text inside it.**

There is no such field. The whole block looks like this:

```json
{"type": "redacted"}
```

In Claude Managed Agents (beta), this block can appear in the message content of agent events, where it is a placeholder for content withheld by Anthropic model policy. It carries nothing besides `type`, so your renderer has no text or reason to extract and should handle the block by its type alone.

Only content that the platform emits contains redacted blocks. Leave them out of anything you send, because the API answers a user event that includes one with a 400 error.